**Keep the token when a resuming request errors or hangs**

A request that resumes a Claude turn might never return, might hit a 429 or 5xx, or might emit an `error` event mid-stream. In all of these cases, send it once more with the token that it already had. Count the cost: the API bills every retry that it serves, produces fresh output for it, and may rerun server tools. New output from the failed stream should be cleared from the screen. In the Resumable Messages beta, this handling includes the 529 error coded `resumption_token_check_unavailable`.